**MCP Member status: what do I get, and what do I owe?**

Under SEP-2148, the Model Context Protocol (MCP) Contributor Ladder created 2026-01-15, a Member joins the GitHub organization with triage rights and can be assigned to issues and PRs. Members may use shortcut approval or review commands on PRs, for example:

```
/lgtm
```

They also appear in the community membership roster, can open PRs in restricted repositories, and become eligible to serve as a Working Group Lead or Interest Group Facilitator.

In return, the project expects Members to go on contributing in good faith, stay responsive on the issues and PRs assigned to them, follow the community guidelines and code of conduct, and help onboard new contributors when they can.